`CLAUDE_CODE_OAUTH_REFRESH_TOKEN` holds an OAuth refresh token for claude.ai authentication in Claude Code. When it is set, `claude auth login` exchanges the token directly and doesn't open a browser. The exchange replaces the refresh token, so each one works once. `CLAUDE_CODE_OAUTH_SCOPES` must be set too, listing the space-separated scopes the token was issued with. Project and local settings are ignored for both variables.

```bash
export CLAUDE_CODE_OAUTH_REFRESH_TOKEN="your-refresh-token"
export CLAUDE_CODE_OAUTH_SCOPES="user:profile user:inference user:sessions:claude_code"
claude auth login
```